Cutting a tool call's input partway through leaves something that a JSON parser cannot accept, and the Compliance API does cut long inputs in the remote session transcripts it returns to Claude Enterprise organizations. You have two safe options. One is to skip any `tool_use` block marked `"truncated": true` and parse the rest. The other is to request the transcript again with a higher byte cap, where `-1` asks for the server maximum of about 1 MiB per string. The cap in question is `tool_use_input_max_bytes`, whose default is 10,000 bytes.